A catering company's chatbot on the Claude API describes menus and prepares price estimates for events. Reviewing test results, the developer asks whether an occasional wrong menu detail or a slightly off estimate is tolerable. Among the suggested task metrics for a Claude support chatbot, the two that cover these cases both carry a 100 percent target.

Response accuracy assesses whether general company and product information is correct, judged against the information Claude was given in context. Each statement about menus or delivery areas gets compared with the text in the prompt.

Content generation effectiveness measures whether Claude determines correctly when to generate content, such as a quote, and how relevant and accurate that content is. An estimate offered at the wrong moment counts against it, and so does a wrong total. The target is 100 percent because this information is vital to a successful customer interaction.